Claude became the most-used AI tool at World Wide Technology (WWT), a global technology solutions provider that began using it in February 2026. Anthropic's case study reports that usage started at a couple hundred people in the first month and grew to about 9,000 a month. The employees using Claude have built more than 200 custom skills.